To diagram how the parts of a system connect on an html-plan page, an author writes three kinds of plain-text lines:

```
db   = scheduled_messages [db]
| api | db |
api -> db : insert
```

The first defines a node, the second lays nodes out as a grid row, and the third draws an arrow with a label. Such a diagram should stay at no more than 12 nodes across 2–3 columns. The html-plan skill, from the GitHub repository anthropics/claude-plugins-community, calls this block `doc-flow` and reserves it for content the main blocks cannot show.